**Hook (Claude Code)**

A hook is a handler you define that Claude Code executes automatically at a specific point in its lifecycle. Examples of such points are before a tool runs, after a file edit, and at session start. The handler can be a shell command, an HTTP endpoint, an MCP (Model Context Protocol) tool, an LLM prompt, or a subagent. Hooks are deterministic, firing at fixed lifecycle points rather than at the model's discretion.